For an hour Mei has been hunting a typo. Her request to replace the secret that signs her logistics firm's event deliveries keeps coming back as `404`, yet the URL looks correct character by character.

The URL may be fine. The Claude API endpoint `POST /v1/organizations/webhooks/{webhook_endpoint_id}/regenerate_signing_secret`, which replaces an organization webhook endpoint's signing secret, is in beta, and every request must include this header:

```
anthropic-beta: webhooks-2026-10-07
```

Without it, the API answers `404`, exactly as if this API did not exist, so a missing header looks the same as a wrong path. Mei should check her headers first. If the header is present and the `404` remains, there is a second known cause: Anthropic turns organization webhook endpoints on for each organization, and requests return `404` until that happens. Organizations with HIPAA readiness enabled do not have access to the feature.